**How the proposal-builder review is structured**

Anthropic's Small Business plugin, kept in the GitHub repository anthropics/knowledge-work-plugins, includes a skill called proposal-builder. The skill has an output template for the review, which is the message a business owner reads before a proposal goes to a customer. The template starts from one premise: an owner checks two things before sending, the price and the scope. The review is arranged around those two checks.

```
## Proposal — <customer>, <job in four words>

**<total>** · <one line on how it was priced>

Based on: <the comparables used, with dates and amounts>

### Open assumptions

- <assumption> — <what happens if it's wrong, in dollars>

### Worth knowing before you send

- <risk, in plain terms>

<DOCX and PDF attached.>

<Send question.>
```

Read from the top, the message names the customer and a four-word job, gives the total in bold with a one-line account of the pricing, and lists the comparables. Assumptions and risks follow, then the DOCX and PDF, and a send question closes it.

Two of the template's rules explain the top of this layout. The first is "Lead with the number." The template reasons that the price is what the owner opens the message to see, so the total sits directly under the heading.

The second is "Always show the comparables." Comparables are the earlier jobs used to set the price, and they appear on the "Based on" line with their dates and amounts. According to the template, they are the difference between a price that the owner can approve in ten seconds and one that the owner rebuilds from scratch.